The `k12-lesson-plan-creation` skill in Claude for Teachers restricts vocabulary when a math lesson is "not IM-confirmed", meaning the conversation holds no signal that the teacher uses Illustrative Mathematics (IM). In that case its math reference tells Claude not to use IM-specific terminology: no MLR names, no Compare and Connect, and no Stronger and Clearer Each Time. Claude is to use Think-Pair-Share and Turn-and-Talk instead.